**`end_page_number` and `end_char_index` are exclusive**

`end_page_number` and `end_char_index` close the range of a Claude API citation, and neither position is included in the cited range. In a `page_location` citation, used for PDFs, page 5 is expressed as `start_page_number: 5` and `end_page_number: 6`. In a `char_location` citation, used for plain text, "The grass is green. " has `start_char_index: 0` and `end_char_index: 20`. The sentence that follows it starts at index 20.